A data analyst at an accounting-tools company wants to see a customer's country, account state and sign-up timing as the Claude API stores them. He fetches the record and does not find these values among the top-level keys.

They sit one level down. In the example response of the Claude API's Get User Profile endpoint, `GET /v1/user_profiles/{user_profile_id}`, the user profile (a record of an entity that a platform serves) contains an `external_user_details` object:

```json
"external_user_details": {
  "account_status": "active",
  "country": "US",
  "email_hash": null,
  "entity_type": "business",
  "name_hash": null,
  "onboarded_at": "2024-11-02T08:15:00Z",
  "reference_id": "user_12345"
}
```

Here `account_status`, `country`, `entity_type` and `reference_id` are strings, and `onboarded_at` is a timestamp. Both `email_hash` and `name_hash` are null in this example, so his parsing code should cope with null in those two places.